**Retiring an agent and viewing its versions**

An agent in Claude Managed Agents (beta) cannot be deleted. It can be created, retrieved, updated and listed, and retiring it means archiving it, which is permanent: the agent turns read-only and new sessions cannot reference it. The call is `agents.archive` in Python and TypeScript and `Agents.Archive` in Go. Seeing which versions of an agent exist is a separate operation, `agents.versions.list`, or `Agents.Versions.List` in Go.

```
client.beta.agents.archive          # Go: client.Beta.Agents.Archive
client.beta.agents.versions.list    # Go: client.Beta.Agents.Versions.List
```